Agent, environment and session are the three objects a developer creates for a first app on Claude Managed Agents, which is in beta. After an Anthropic SDK is installed, the agent is defined with a model, a system prompt and tools. The environment describes the sandbox the agent runs in. The session references both by ID and is the running instance that performs a task. The application then sends the session a message while streaming its events, the messages that pass between application and agent.